**The Five Phases of Anthropic's FDE Agent Methodology, in Order**

Anthropic's forward deployed engineering (FDE) team, which works with enterprise customers on agent deployments, described its methodology in December 2026 as 13 steps grouped into five phases. A use case moves through them in this sequence.

**Phase 1: Prioritize the use case.** Three questions are decided here: whether the work is agent-shaped, whether it is worth building, and whether the organization is ready to build it.

**Phase 2: Discover and design.** The team runs discovery on how the work is done today. It also designs three things: the agent architecture, the agent platform, and the acceptance criteria.

**Phase 3: Build, evaluate, and prove it in production.** An agent prototype is built and the evals, the tests that measure the agent, are created. The team hillclimbs the agent against those evals, meaning that it improves the agent against them. Production is set up, and the agent runs in production shadow mode alongside the team that does the work today.

**Phase 4: Go live.** The go/no-go decision is made on the basis of the evidence, and go-live sign-off is finalized.

**Phase 5: Sustain.** The agent is rolled out. Human review is reduced as the agent earns trust, and an owner is named who keeps measuring it.

The FDE team presents the 13 steps as a build loop that a use case moves through and then out of, into Sustain. When another use case arrives, it begins again at Step 1 and uses the same platform.